A 13% gain in fact recall, measured on Anthropic's internal commerce memory eval suite, came with no added latency in the conversation. Anthropic credits both results to writing memory asynchronously, where a separate background agent extracts facts from the conversation outside the user-facing turn. The figure appears in "A guide to the anatomy of effective commerce agents" by Ali Shazal and Matthew Koen, published on September 2, 2026.